**`caller` naming code execution**

`caller` appears on a `tool_use` block when programmatic tool calling is used on the Claude Messages API. If it names code execution, Claude's code made the call. That rules out async handling, in which a slow call is first answered with a `tool_result` whose `status` is `"running"`. The application owes such a call a final result, for example:

```json
{ "type": "tool_result", "tool_use_id": "toolu_07", "content": "Index rebuilt: 4,210 records" }
```